**Admin here. Our developers use the Code tab in Claude Desktop with the sandbox on. Any risk in rolling out Claude Code managed settings?**

There is, so check when Claude Code applies the policy that Claude Desktop passes to it before you add managed settings. Unless your highest-priority managed source sets `parentSettingsBehavior` to `"merge"`, Claude Code can drop the policy that Desktop supplies. If only Desktop turned the Bash sandbox on (the operating-system limits on file writes and network hosts for shell commands Claude runs), dropping that policy turns the sandbox off. Windows has a second side effect: once you create a managed settings file, users lose WSL sessions until you allow them.